It looks like a typo hunt. A developer-tools company's changelog agent fails at session creation with a 400 error, and both lists seem to name the same site:

```
allowed_hosts:   ["example.com"]
allowed_domains: ["docs.example.com"]
```

Nothing is misspelled. In a Claude Managed Agents environment with `limited` networking, an `allowed_hosts` entry matches one exact host unless it starts with `*.`, as the October 7, 2026 release notes described. A bare `example.com` does not cover its subdomains, so `docs.example.com` is not within `["example.com"]`. Session creation fails when an enabled web tool's `allowed_domains` holds an entry outside `allowed_hosts`.

The developer adds `docs.example.com` to `allowed_hosts`, which also opens that host to the sandbox, or removes it from the tool's `allowed_domains`.